A workload on the Claude API that outgrows 200K tokens of context or 64K tokens of output has passed the limits of Claude Haiku 4.5, which charges $1 per million input tokens and $5 per million output tokens. The newer Haiku holds 1M tokens of context, writes up to 128K tokens, and is priced from $0.10 input and from $0.50 output per million tokens. That model is Claude Haiku 5.5.